A systems administrator at a school district has been handed a list of Zoom credentials for a new chat bot and asked to put them where the code can read them. He wants the exact variable names.

The chatbot setup guide in the Zoom plugin, a partner-built Claude plugin in the anthropics/knowledge-work-plugins repository, defines six variables in a `.env` file:

```bash
# .env
ZOOM_CLIENT_ID=your_client_id_here
ZOOM_CLIENT_SECRET=your_client_secret_here
ZOOM_BOT_JID=v1abc123xyz@xmpp.zoom.us
ZOOM_VERIFICATION_TOKEN=your_webhook_secret_token
ZOOM_ACCOUNT_ID=your_account_id

PORT=4000
```

`ZOOM_BOT_JID` holds the bot's JID, which takes the form of an address at xmpp.zoom.us. The webhook secret token belongs in `ZOOM_VERIFICATION_TOKEN`, even though the prerequisites call it the Secret Token. Spelling matters because the example code reads values by name, as in `process.env.ZOOM_CLIENT_ID` and `process.env.ZOOM_BOT_JID`. The port is set to 4000.